A tax-preparation helper built on the Claude API lets its main model consult a second model on tricky returns. Token costs have crept up, and the developer's workaround is estimating the second model's share in a spreadsheet.

The second model is reached through the advisor tool, and API tracing now reports on it directly. API tracing is the Claude Platform feature that exports spans for API requests to an OpenTelemetry destination. On December 16, 2026, it began covering the advisor tool's calls to its model.

Every such call gets its own `anthropic.model_request` span, which carries the advisor's model and its token usage. In the tracing backend, the developer selects `anthropic.model_request` spans that show the advisor's model and adds up their token usage. The measured total replaces the spreadsheet estimate.